**Allowed block types inside `search_result.content`**

The `content` array of a `search_result` block accepts one kind of entry: text blocks. Images and other media are unsupported inside search results in the Claude API. The limit holds whether the result arrives in a user message or in a tool result. It concerns the inside of the block only, so in a Messages API user message an image block may still sit next to a `search_result` as a separate block.

```json
"content": [
  { "type": "text", "text": "The actual content of the search result..." }
]
```